Three parts of a React Native app's Zoom video stack can fall out of step with each other: the React Native wrapper, the native Zoom Video SDKs and the documentation. Any one of them may drift independently, so a developer cannot assume that the other two have kept pace with it. This caution comes from `version-drift.md`, the "Version Drift" troubleshooting guide for React Native in the Zoom plugin's Video SDK skill. The Zoom plugin is partner-built, helps Claude plan, build and debug Zoom integrations, and is published in the anthropics/knowledge-work-plugins repository on GitHub.